Nobody at a 3D-printing farm wants to click through every job that the queue-managing agent touches, so the developer lets the server judge each call. She then wonders whether her app needs an approval screen at all.

It does. In Claude Managed Agents (a beta API, reached through `client.beta` in the TypeScript SDK), that setting is `permission_policy: { type: 'auto' }`. When the server reaches no determination about a call, the call can evaluate to `ask`: its tool-use event carries `evaluated_permission === 'ask'`, and it waits until the client sends a `user.tool_confirmation` event that allows or denies it.

A call that the server itself denies follows a different path. Its event shows `evaluated_permission === 'deny'`, and nothing waits. The agent receives an error tool result and the session keeps running. Her screen should therefore list only the `ask` calls, because confirming a server-denied call returns a 400.